Up to one hour of continued successful requests, followed by failing requests to the workspace: that is the pattern on Claude Platform when the service storing a workspace's encryption key becomes unreachable. Getting that key management service reachable again is what resolves it. The situation arises for workspaces with a customer-managed key (CMEK), meaning Anthropic encrypts their data with a key the organization holds itself, in AWS KMS, Google Cloud KMS or Azure Key Vault.